Suppose a teammate in Slack needs to know what a policy says, what a runbook covers, or what was decided earlier. The Anthropic product for these questions is Claude Tag. Mention `@Claude` in the channel, and it looks through the docs connected to that channel and puts its reply in the thread. It can also work without connected docs, answering from the Slack channel itself.